**Q: My friend has a Claude beta feature that I can't find anywhere in my account. We both use Claude, so why the difference?**

Your plans may be the reason. Availability of Claude's beta and research preview features, the ones offered before general availability, varies by plan, so two people using Claude won't necessarily have access to the same set. To check, open the Claude Help Center article "Available beta and research preview features," find the feature in its table and click the feature's name. The linked article is where you confirm which plans support it. Do this for each feature you're interested in, since support for one beta feature on your plan doesn't tell you about another.